A trainee advisor has model portfolio figures from Vanguard in front of him in Claude. One model has characteristics he likes, and he asks his mentor whether he can treat what he sees as a recommendation.

His mentor points him to the listing for Vanguard Advisor Tools, the Claude marketplace connector that supplied the figures. It carries this statement: "Third-party tools are provided for informational purposes only and do not constitute investment advice."

The answer to his question is therefore no. The connector returns detailed model portfolio data for a target portfolio, including expense ratios, asset class, start date and portfolio characteristics, and the listing presents this as material with which advisors can research and compare solutions. The data is also limited to publicly available US models, and the connector does not access any client or account information.